**No user ID from `getUserContext`**

A Zoom App that asks the Zoom Apps SDK who is using it will sometimes get back only minimal data, without a user ID.

```javascript
const user = await zoomSdk.getUserContext();
```

This happens when the participant is an external guest who has no Zoom account, and for such a guest the app's use of APIs is very limited too. The guest mode example in the Zoom plugin, part of Anthropic's `knowledge-work-plugins` repository, calls this condition the Unauthenticated state.